**A content block that never closes**

While streaming from the Claude API, a strict tool call may end with its content block still open and its input incomplete. What goes into the follow-up request? Nothing from that call: it is left out. Developers who already handle fine-grained tool streaming (`eager_input_streaming`) may be tempted to treat the truncated text like any other unparseable input and return it in an error `tool_result`. That route, the `INVALID_JSON` pattern, does not cover a strict call whose block remains open.